**Q: What is parse-before-check?**

Parse-before-check is one of the candidate patterns that Claude looks for in the Default Attack Surface Reduction stage of the attack-surface-analysis skill, part of Anthropic's Claude Security plugin for Claude Code. It occurs when input is parsed or verified before the code checks whether that type of input is enabled in configuration. The order matters: if parsing comes first, everything the parser touches is attack surface, even when the feature is off. The stage's configuration gating rule calls for the opposite order, with the enablement check running before any parsing of attacker input.